Step 2 of Sign in with Claude, the Claude Platform beta for logging users in to your app, is a check on the callback. After the user signs in to Claude and approves the app, `auth.claude.com` redirects the browser with a code, `state`, and `iss`, and the browser passes that request to your back end. There you verify `state`, the random value stored at the start, and `iss`, the name of the sign-in's issuer. Only after those checks does Step 3 send the code to `auth.claude.com`.